Dmitri is writing a typed client library for the Claude API's organization endpoints. One part of his code describes where a role comes from, and he needs to know how many cases to define and what to call them so that his types match the official ones.

The Claude API's RBAC Roles reference defines a type named `RBACRoleSource`, and it is one of two variants:

```
RBACRoleSource = RBACRoleSourceBuiltIn or RBACRoleSourceCustom
```

A value of this type is therefore either an `RBACRoleSourceBuiltIn` or an `RBACRoleSourceCustom`. The definition names no third variant. For Dmitri's library, that means modelling `RBACRoleSource` as a choice between two alternatives and writing one branch for each wherever his code handles the type. He keeps the names exactly as the RBAC Roles reference spells them, including the capital letters in `RBAC` and in `BuiltIn`.